**A local tool server that stopped after an update**

Yusuf, an analyst at a logistics company, runs a small MCP server on his own laptop so that Claude Code can use his query tools. After an update the server is no longer running, though he changed nothing in its configuration.

His company is managed in Anthropic's Enterprise Admin Console, which explains it. Claude Code 2.1.335 (December 3, 2026) changed behavior for organizations managed there: Claude Code began stopping local MCP servers when the "Allow local MCP servers" setting is off. The exception is a server that an admin's allowlist names.

The remedy sits with his administrators. Yusuf can ask them to name his server in the allowlist, which leaves the setting off for other local servers, or to turn "Allow local MCP servers" on.